**Where do I look for a quick summary of a hill-climbing run so far?**

*A teammate started `/claude-api hillclimb` on our Claude chatbot and went on leave. I want the story without reading transcripts.*

Open `narrative.md` at the top of `.claude/hillclimb/<flow>/`. It is a model-authored running executive summary, rewritten after every round of the eval loop. Two other files sit beside it. `metrics.md` is a free-text markdown rubric explaining what each metric means, and the full report viewer renders it, so go there if a metric name is unclear. `_state.json` holds the loop state and the report config, including fields such as `current_round` and `best`, which tell you where your teammate stopped.